**Some controls in my security posture report are `descriptive` and others are `not_applicable`. What do those labels tell me?**

Both are values of a control's `status` field in the Compliance API response from `GET /v1/compliance/organizations/{organization_id}/security_posture`. A `descriptive` status means the control is there purely for information. A `not_applicable` status means the control doesn't apply to your organization.

While a control has either status, its `attestation` field is null. Note that `descriptive` is also a value of the separate `rating` field, where it is broader: it means not rated, and it includes controls that do not apply or could not be read. Check which of the two fields you are looking at.